Information about every HIPAA-covered healthcare provider in the United States is held, according to a Claude marketplace listing, in a single registry. That registry is the US National Provider Identifier Registry, shortened to NPI Registry. The claim about its coverage comes from the marketplace page named "NPI Registry", which offers a connector through which Claude can access it.